A community theater's box-office agent is forty messages into a session when the matinee is cancelled. The developer's fix so far has been to throw the session away and start a new one with edited instructions, which loses the whole conversation.

Claude Managed Agents (in beta) can update system-level guidance while the session continues. On a model that supports it, send a `system.message` event. It gives the agent privileged system-level context that applies to the turn it accompanies and to every turn after that one. In Python, where `session` is the existing session:

```python
client.beta.sessions.events.send(
    session.id,
    events=[
        {
            "type": "system.message",
            "content": [
                {"type": "text", "text": "Sunday's matinee is cancelled. Offer the evening show."},
            ],
        },
    ],
)
```

The API rejects the event if the agent's primary model doesn't support mid-conversation system messages.